Request headers on a Claude custom connector can be used together with OAuth, including OAuth with your own pre-registered client credentials. Claude sends the headers on every request to the MCP server alongside the OAuth bearer token. They can verify where a request came from, pass additional client metadata, or serve tunnels and gateways that need their own routing header. One name is unavailable: `Authorization` can't be configured as a request header on an OAuth connection, since OAuth uses that header.